Token counting is the Claude Platform feature to use for estimating a request's input tokens when that request has tools. The estimate includes the tools themselves. Anthropic publishes per-model token counts for the tool use system prompt, the prompt that the Claude API adds automatically when `tools` is used, but not every model is in that table. Token counting also works for the models that the table leaves out.